**Invoices don't always carry a PO number. How can a field be required and still absent?**

*Beginner here, using structured outputs with Claude Opus 4.7.*

Require the key and let its value be `null`. On Claude 5.5 and earlier models such as Opus 4.7, structured outputs (responses constrained to your JSON schema) can skip an optional property listed before a required one and lose its value. Putting every property in `required` prevents that:

```json
{
  "type": "object",
  "properties": {
    "po_number": { "type": ["string", "null"] },
    "vendor": { "type": "string" }
  },
  "required": ["po_number", "vendor"],
  "additionalProperties": false
}
```

The pattern has a price. Every property that allows `null` counts as a parameter with a union type, and a request may have 16 of those, totaled across all its strict schemas. Here `po_number` uses one.